**What do I have to hook up so a Claude Managed Agents agent can get its changes onto a branch for a pull request?**

Connect the GitHub MCP server. With it, an agent in Claude Managed Agents (beta, header `managed-agents-2026-04-01`) can create branches, commit changes and push them, which is the documented route to pull requests. Declare the server on the agent in Python and expose its tools:

```python
mcp_servers=[
    {
        "type": "url",
        "name": "github",
        "url": "https://api.githubcopilot.com/mcp/",
    },
],
tools=[
    {"type": "mcp_toolset", "mcp_server_name": "github"},
],
```

The agent definition holds the server URL but no authentication token. A GitHub token needs the `repo` scope to create PRs. In a `limited` environment, session creation fails with a 400 error unless the server's host is in `allowed_hosts` or `allow_mcp_servers` is `true`.